**Q: If I want my Claude spend to show up in Finout, I have to export the numbers and load them by hand, right?**

No. Finout's listing in the Powered by Claude directory on claude.com says that its Claude integration ingests cost and usage data automatically via Claude's Admin API. Teams then get visibility across models, tokens, service tiers and workspaces, and the Claude figures sit alongside other cloud and SaaS spend in one unified view. Finout is a FinOps company, and it describes its work as turning complex, shared spend into reliable ownership, allocation, unit economics and planning. The directory files it under Data and analytics.